Organization instructions, the custom instructions that owners set on Claude Team and Enterprise plans, are included in every message sent by everyone in the organization. Their length therefore affects every conversation they apply to. Shorter instructions help keep those conversations efficient, so owners should aim for concise, clear text that gives direct and specific guidance in place of lengthy explanations.